**How do I find out when somebody retags a project?**

Watch the Activity Feed of the Claude Enterprise Compliance API for the `claude_project_tags_updated` activity. Comparing `updated_at` values won't do the job, because a tag change might leave that timestamp as it was.

The activity is sparse. It lists the IDs of the tag keys that changed and never includes a tag key's text or a value. Use it as a trigger: call Get project details to read the current values in the project's `tags` object. To see the text behind a tag key ID, get the tag key by its ID with an Enterprise Admin API key that has the `read:project_tags` scope.